**Error code -32602 in MCP pagination**

Code -32602, labeled Invalid params, is the error that SHOULD result from an invalid pagination cursor in the Model Context Protocol (MCP). A cursor is the opaque string token that a client sends in `params.cursor` to continue a list operation such as `resources/list`. The 2026-07-28 specification states this error handling as a SHOULD recommendation and not as a MUST.